GleanMark lets a user put questions about the U.S. trademark record to Claude. The plugin's listing gives six examples: whether a name is already taken in a category, who owns a mark, how often an owner opposes other applications, why an application was refused, how many applications were filed in a year, and who the top filers are in a class.